# Decision guide: ending, keeping, or restarting a Claude Code watch

A watch is Claude's ongoing work on a pull request, started after `/ship`'s review or by `/steward`. When one ends, Claude Code prints a line that starts `Stopped watching`. Pick the case that matches your goal.

**You want the watch to end.** Type `/ship stop` or `/steward stop`, and the reason shown is `you asked`. A reply of `Nothing to stop. This session isn't watching a pull request` or `No pull request is being watched in this session` means that no watch was running. Scroll up for an earlier `Stopped watching` line.

**You want to close the terminal and return later.** Expect to lose the watch, because it ends with the process that ran it. `claude --continue` brings back only the conversation, with the reason `a watch doesn't carry over when a session is resumed`.

**You want to change git's configuration.** `git remote add`, `git branch -u`, and `git push -u` all change git's settings, and a change to a file that `gh`, `git`, or `/steward` relies on ends the watch. An editor such as VS Code can have the same effect by adding a setting to `.git/config` when it opens the repository or you switch back to it. Review the change, then type the command from the `Stopped watching` line.

**You're answering a permission prompt.** "Yes, and don't ask again" writes `.claude/settings.local.json`, one of the files whose change ends a watch.

**The line says `this session is in plan mode`.** Leave plan mode, then type the command that the line gives.

**The line says `this session runs in the background`.** Open a new terminal in the checkout that holds the branch, run `claude`, and type the line's command there.